**Q: Luminance came back with a long list of change-of-control clauses. In Anthropic's corporate-legal plugin, what happens to that list once it passes the quality check?**

It goes through the judgment layer, the fourth step of the ai-tool-handoff skill in the claude-for-legal repository. For each flagged change-of-control provision, the question is whether this deal actually triggers it. Three points are examined. One is deal structure, because stock sales, asset sales and mergers have different triggers. Another is how the contract defines "change of control", which may be majority ownership, board control or something else. The last is whether there is a carve-out for this type of transaction.

The skill says of this step, "This is the part the tool can't do." The output goes to diligence findings in house format.